"What exactly do I paste into IAM?" asks the backend developer of a trip-planning assistant. Her workspace on Claude Platform on AWS handles Zero Data Retention (ZDR) data that must not persist server-side. She wants uploads and bulk jobs stopped there while travelers keep getting immediate answers.

The feature-lockdown policy does this with one Deny statement scoped to one workspace ARN:

```json
{
  "Version": "2012-10-17",
  "Statement": [
    {
      "Effect": "Deny",
      "Action": [
        "aws-external-anthropic:CreateBatchInference",
        "aws-external-anthropic:CreateFile"
      ],
      "Resource": "arn:aws:aws-external-anthropic:us-west-2:123456789012:workspace/wrkspc_01AbCdEf23GhIj"
    }
  ]
}
```

She replaces the region, account ID and `wrkspc_...` value with her own. The two actions authorize `POST /v1/messages/batches` and `POST /v1/files`, so only creation is blocked. Reading, listing, canceling and deleting are not denied by this statement. The policy grants no permissions by itself and needs an Allow policy, such as `AnthropicInferenceAccess`, attached beside it.